`reg-gap-analysis` is a skill in the AI Governance plugin (`ai-governance-legal`) of Anthropic's claude-for-legal repository that compares a new AI regulation with a company's current governance posture. Step 2 of its workflow, "Extract requirements", instructs Claude to read the regulation, guidance or summary and list every substantive requirement it contains. The list takes the form of a four-column table:

```markdown
| # | Requirement | Citation | Category |
|---|---|---|---|
| 1 | [requirement] | [section] | [see categories below] |
```

The final column assigns each requirement to one of the skill's eight categories.